**Q: After a failed automatic resume on a Python SDK message thread, what does the thread hold on to? Should I clean anything up before retrying?**

When an automatic resume (the follow-up request that continues a stopped turn) fails, or you leave its stream, a message thread (beta) in the Anthropic Python SDK keeps that call's container. It also keeps the call's `system` and `tools` if that call created the thread.

The container needs attention when the call itself started it. In that case, use `thread.update()` before you try again and set `container` to `None`. If the container has skills, set `container` to just `{"skills": [...]}` instead. The retry starts the call over, so output is billed again and tools can run again.